**Comparing a failing connector tool call inside and outside Claude**

To find out why an MCP server's tool fails in Claude with "Unexpected error while invoking tool", a developer compares the call inside and outside Claude. The server's logs show what the tool handler raised when the failure happened and whether the problem hits all of the connector's users or a single account. An unexplained failure goes to Anthropic along with the tool's name and the time it occurred. The outside half of the comparison, done before reading the logs, is repeating the identical tool call against the server in MCP Inspector.